A marketing agency keeps a separate workspace per client inside its Claude Console organization. Account managers rotate between clients every quarter, and someone currently clicks through each reassignment by hand.

The Admin API can handle these moves. Its workspace membership requests, with each path following `https://api.anthropic.com/v1/organizations`, are:

```
POST   /workspaces/{workspace_id}/members             # add a member
POST   /workspaces/{workspace_id}/members/{user_id}   # change the member's role
DELETE /workspaces/{workspace_id}/members/{user_id}   # remove the member
```

Moving a manager from one client to another means an add on the new workspace and a delete on the old one. Because these calls alter who has access, all three are sensitive actions, the group of Admin API requests meant to be sent with an access token. The agency's rotation script should use a token with the `org:admin` scope, which is short-lived and limits the damage of a leak.